A vulnerability may sit in the SDK that a local server was built on, and not in the server's own code. Administrators then have to work out which machines in the fleet run anything based on the affected SDK version, a search that can take days. It shrinks to minutes when the organization holds a software bill of materials (SBOM) for each of its local Model Context Protocol (MCP) servers.